A team runs a legal-drafting platform on the Claude API and offers Enterprise Frontier Safeguards (EFS) to the law firms it serves. One Monday, a firm's requests start failing, and the support queue is the first place anyone hears of it. The engineers had treated approval as a one-time onboarding step.

Approval can change later. Anthropic can withdraw a customer's approval for EFS, and it can then refuse that customer's requests in a workspace that has EFS turned on. A platform that learns of this from failed requests learns late.

Regular status checks after onboarding catch the change sooner. The team adds a scheduled job that retrieves each firm's user profile and reads `programs.efs`. When `programs.efs.status` is `rejected`, the team moves that firm's traffic off EFS.